Claude's edits in Word and Excel appear as tracked edits or highlighted cells, according to Anthropic's product overview page, so that the user can review them. The page lists this under the heading "You have control and the final say." It adds that Claude cites sources and that, if the user prefers, Claude asks before it acts.